**Worked example: examining a currency pair with LSEG's LFA MCP Server**

Suppose an analyst using the LSEG Financial Analytics Plugin, a partner-built plugin in Anthropic's anthropics/financial-services repository, wants a rounded view of one currency pair. All the tools below come from the same place, the LFA MCP Server of LSEG (London Stock Exchange Group), so the analyst sets up no further connector.

The analyst begins with `fx_spot_price`, giving the ISO currency pair and receiving mid, bid and ask rates. Next comes `fx_forward_price` for one chosen tenor or date, which returns forward points, the outright rate and carry. To see every standard tenor at once, the analyst lists the curves in `fx_forward_curve` and then calculates forward points along the chosen one.

Volatility is the third question. `fx_vol_surface` generates an FX volatility surface with the SABR model, laid out across tenors and delta strikes.

If the analyst wants to value an option, `option_template_list` shows which option templates are available for pricing. `option_value` then handles vanilla, barrier, binary or Asian options and returns the premium, risk metrics and the full Greeks, the sensitivity measures delta, gamma, vega, theta and rho.

Historical context comes last. `tscc_historical_pricing_summaries` returns pricing summaries for any RIC (an instrument identifier), so the analyst can request daily, weekly or monthly history, or intraday intervals between 1 minute and 1 hour for a closer look.